**Refactoring note: moving batch waiting and collection into two helpers**

Our Python scripts for Claude's Message Batches API each repeated the same code after submitting their asynchronous requests. This change extracts it into two functions. The header of a full script stays as it was, since `time` drives the waiting and the two types are needed for building requests.

```python
import anthropic
import time
from anthropic.types.message_create_params import MessageCreateParamsNonStreaming
from anthropic.types.messages.batch_create_params import Request

client = anthropic.Anthropic()

def wait_for(batch_id):
    while True:
        batch = client.messages.batches.retrieve(batch_id)
        if batch.processing_status == "ended":
            return batch
        time.sleep(10)

def collect(batch_id):
    results = {}
    for result in client.messages.batches.results(batch_id):
        if result.result.type == "succeeded":
            msg = result.result.message
            results[result.custom_id] = next((b.text for b in msg.content if b.type == "text"), "")
    return results
```

`wait_for` keeps the rhythm of Anthropic's end-to-end example, checking every 10 seconds until the status is `"ended"`. Callers run it before `collect`, as that example requests results only after the batch has ended.

`collect` relies on two fields of each item. `result.result.type` states the outcome, and the message is read for `"succeeded"` alone, so other outcomes leave no entry in the dictionary. `result.custom_id` says which request the item belongs to.

The text is found by looking for a block whose type is `"text"`, not by taking whichever block comes first. A succeeded message without such a block is stored as `""`.

Scripts that number their requests with `enumerate()`, as in `custom_id=f"classify-{i}"`, can trace each key to its input and print the output like this:

```python
for custom_id, classification in sorted(results.items()):
    print(f"{custom_id}: {classification}")
```